Over three years, many people have touched the chat backend of a fitness-coaching app, which builds the `messages` array itself. Nobody knows every place where it alters instructions or old turns. The current maintainer planned to search the code by hand before migrating to Claude Fable 5.2.

The Claude API can report those places. Claude Fable 5.2 runs a prefix check, which fails with a 400 error when `system`, `tools`, or earlier messages change mid-conversation and thinking blocks are then sent back. A test session reveals the failures:

1. Send the beta header:

```text
anthropic-beta: thinking-binding-controls-2026-08-01
```

2. Set `thinking.block_binding.prefix_mismatch_behavior` to `"drop_block"`, which drops the affected blocks so the request continues.
3. Log `input_transformations` throughout the session.
4. Fix every `prefix_binding_mismatch` entry.

Apps whose history is managed by Claude Code, claude.ai, Claude Managed Agents, or the Claude Agent SDK need no change for this check.